Starting a recipe-planning server from scratch, Chloe follows an older tutorial whose checklist includes asking the client for folders, borrowing the client's model and sending diagnostics over the connection. She wonders whether to build all three.

Those are Roots, Sampling and Logging in the Model Context Protocol (MCP), and SEP-2577, created 2026-04-14 with Final status, deprecates them. New implementations SHOULD NOT add support for them, with one exception: when support is needed for backward compatibility with existing counterparts.

Chloe has no existing client that depends on these features, so she skips them. She uses alternatives that the proposal names: tool parameters or server configuration for directory context, a direct LLM provider API for completions, and stderr on a stdio transport for logs. The current MCP specification, rather than the archived SEP, carries the authoritative requirements.